The `--resource` flag of `ant beta:sessions create` is how the "Agents that remember" workshop (Code with Claude 2026, Workshop W3, in anthropics/cwc-workshops) attaches memory to a Claude Managed Agents session. When its value is a JSON object of type `memory_store`, the flag mounts that store into the session's container. A memory store is a persistent, filesystem-like store that an agent can read from and write to across sessions. The workshop uses a preview build of the `ant` CLI.

```bash
ant beta:sessions create --agent "$AGENT" --environment-id "$ENV" \
  --resource '{"type":"memory_store",...}'
```

`$AGENT` and `$ENV` hold the agent and environment IDs, and the ellipsis stands for the object's remaining fields.